**A judge explanation that quotes tags**

A judge model that answers in XML may need to discuss XML tags in its reasoning. When Claude 3.5 Sonnet graded an answer about combining tags with chain of thought reasoning, its `<explanation>` contained literal `<thinking>` and `<answer>` tags. For that question the log recorded "XML parsing error: mismatched tag", and grading then carried on with the following question. The incident comes from the summary-indexing end-to-end run recorded in the Claude Cookbook "Retrieval augmented generation" guide of July 2024, and it shows that verdict parsing is not guaranteed to succeed.